**Design note: a market report assistant on the Claude API**

*Goal.* An analyst describes a product category, supplies a few links to vendor pricing pages, and wants a comparison with computed averages delivered as a file.

*Background research.* The analyst has no links for general news about the category, so this step goes to the web search tool, whose purpose on Claude Platform is searching the web and citing results. The request below, written with the Python SDK, covers this step:

```python
client = anthropic.Anthropic()

response = client.messages.create(
    model="claude-opus-5-6",
    max_tokens=4096,
    messages=[
        {
            "role": "user",
            "content": "Search for recent news about the home battery market",
        }
    ],
    tools=[{"type": "web_search_20250305", "name": "web_search", "max_uses": 10}],
)
```

The API runs searches in a server-side loop and may pause a long turn with the stop reason `pause_turn`. The application then continues by resending the conversation with `response.content` as an assistant message and the same `tools` list.

*Vendor pages.* These addresses are already in hand. Reading content from specific URLs is what the web fetch tool is for, so this step uses fetch and leaves search for the open-ended research.

*Calculation and output.* Averaging the prices and producing the report file go to the code execution tool. It executes Python and Bash in a sandboxed container, and data analysis and file generation are among its stated uses. It also supports iterating on a solution, so a first script that mishandles a price format can be corrected and run again.

*Summary of assignments.* Search handles the topic with no known address, fetch handles the supplied links, and code execution handles the numbers and the file.